With lab meeting tomorrow, an oncology research associate wants maps that show how much of each cell type lies under every spot of a tumor section. Her deconvolution model has finished training.

A trained DestVI model in scvi-tools returns the per-spot cell type proportions through `get_proportions()`. The scvi-tools skill in Anthropic's bio-research plugin writes each cell type's values into `adata_spatial.obs` as a column named `prop_` followed by the cell type. It then plots those columns with squidpy's `sq.pl.spatial_scatter`:

```python
proportions = spatial_model.get_proportions()

for ct in adata_sc.obs['cell_type'].unique():
    adata_spatial.obs[f'prop_{ct}'] = proportions[ct]

sq.pl.spatial_scatter(
    adata_spatial,
    color=[f'prop_{ct}' for ct in adata_sc.obs['cell_type'].unique()[:6]],
    ncols=3
)
```

Here `spatial_model` is the trained DestVI model and `adata_sc` is the single-cell reference that supplies the cell type names. This example plots the first six cell types in three columns.